**Q: My team is hopeless at attaching receipts in Expensify. Does Claude catch that at tax time? And can it get my contractor list from there too?**

It is set up to catch the missing receipts, but it won't build the contractor list from Expensify. The tax-season-organizer skill in Anthropic's Small Business plugin uses Expensify as read-only search. In quarterly mode it takes category-grouped expense totals for the deduction side of the estimate.

The skill also has Claude search for expenses with no receipt attached and report both the total and the count. Your accountant acts on that line, because an expense without a receipt is a deduction that may not hold.

Expensify does not carry contractor payee detail suitable for a 1099 list, so the skill tells Claude not to build one from it.